Organization trust in Claude Managed Agents (beta) lets another organization's API keys and access tokens work in your `limited` cloud sandboxes, but it is no reason to keep them there. The agent's tool settings, approvals, and budget do not apply to calls made with those credentials. Malicious code in a sandbox can also send your data to a trusted organization. As a separate job after the migration steps, move the calls that still use these keys out of the sandbox and remove the keys, including any stored in a vault.